**Q: Someone told me that if you message Anthropic support nicely they'll send a coupon for Claude Max. Worth trying?**

It won't work. Anthropic's Support team cannot issue one-off discounts or coupons, and there are no standing discounts available on request. None of the individual Claude plans, meaning Pro, Max and Ultra, has standard discounted pricing. Anthropic does occasionally run limited-time promotions, and these are typically announced through its official channels when they are available. To hear about one, follow Anthropic's official social media accounts or sign up for its newsletter.